**`exceeds limit 100` — is that too many requests or connections? Seen in the tunnel client log, MCP tunnel, Claude Enterprise.**

Neither. The message `exceeds limit 100` is about the route limit, so the thing to count is the routes on your tunnel. There are three ways to resolve it. You can remove routes, starting with any that lead to MCP servers you no longer use. You can move some of the routes to another tunnel. Or, if you need them all where they are, you can ask your Anthropic account team about the route limit.